**Q: Does each person on a Claude Team plan get a personal allowance of API credit? We have ten Standard seats and two Premium seats.**

Seats determine the amount, but nobody gets an individual allowance. On a Team plan, the Claude API credits for all seats are pooled into a single monthly balance. Each Standard seat contributes $20 USD and each Premium seat contributes $100 USD, up to a cap of $500 USD for the whole pool.

Your ten Standard seats add $200 USD and your two Premium seats add another $200 USD, so the pool is $400 USD a month, which is under the cap. The seat count used is the one on your plan at the start of the billing month. That rule applies to your very first credit as well as to every later one.